**Q: I administer Claude Code for our company. As far as I know, signing people in through our identity provider means maintaining an `apiKeyHelper` script. Still true?**

Not since Claude Code 2.1.347, released December 14, 2026. That version added company sign-in through device management. As the admin, you set two values in managed settings:

- `inferenceIdpOidc`
- `ANTHROPIC_BASE_URL`

With both in place, people sign in through your company's identity provider, and no `apiKeyHelper` script is needed. The values belong in managed settings, the configuration that you distribute through device management. Because the feature arrived in 2.1.347, check the installed version on your machines with `claude --version` before you retire the script.